# How to move a Claude Sonnet 5 integration to Claude Sonnet 5.5

Most of the work in this Claude API migration is in request settings rather than prompt text.

**1. Keep your prompts at first.** Prompts written for Claude Sonnet 5 should perform well on Claude Sonnet 5.5 unchanged, and the prompting patterns for Claude Sonnet 5 are still a reasonable place to begin. Check the model choice too: an Opus model is the better fit for the hardest long-horizon work.

**2. Measure effort again.** Effort is the main control over how much Claude Sonnet 5.5 thinks, and through that it governs quality, latency, and cost. The levels have been recalibrated, so `medium` on Claude Sonnet 5.5 doesn't yield the amount of thinking that `medium` yielded on Claude Sonnet 5. Sweep the levels against your own evals instead of copying the old value.

**3. Begin the sweep at the level that suits the workload.**

- General work that is neither agentic nor latency-sensitive: `high`, the Claude API default.
- Agentic coding and multistep tool use: `medium` when tasks are well specified, `high` when they are harder or longer.
- Chat and other latency-sensitive work: `medium` or `low`, since more effort delays the start of the reply.

Raise the level if quality calls for it.

**4. Resize `max_tokens`.** The limit has to hold both the thinking and the reply. On Claude Sonnet 5.5, thinking tokens count toward `max_tokens` even when the thinking content isn't returned to you, so a value chosen for a request without thinking can cut the reply short. For agentic coding, set `max_tokens` to 128,000, which is the model's maximum, and stream the response.